**Troubleshooting guide: a disabled `anthropic_beta_telemetry_destination`**

In the Anthropic Terraform provider (public beta), the `anthropic_beta_telemetry_destination` resource stands for an OpenTelemetry destination, an OTLP/HTTP endpoint to which workspace spans are exported. These questions help when one has been disabled.

*Is the destination managed by Terraform yet?* If it exists but Terraform does not track it, import it by its destination ID. In this example, `example_beta_telemetry_destination` is only a sample name for the resource:

```shell
terraform import anthropic_beta_telemetry_destination.example_beta_telemetry_destination '<destination_id>'
```

*Who disabled it?* Look at `state.disabled.reason`. This read-only attribute tells whether the action came from a caller or from the API, and it explains why whenever the API was the one that acted.

*Which reasons can appear?* There are four nested attributes under `state.disabled.reason`, each read-only: `caller`, `invalid_address`, `redirect` and `sustained_failure`.

*Where is more detail about failed deliveries?* The separate read-only attribute `delivery_health.traces.last_error` describes the most recent failed delivery, with messages such as `invalid address`, `redirect (status 301)` or `timeout`. The message `invalid address` is used both for a hostname that doesn't exist and for an address that isn't publicly routable. A later successful delivery does not clear the message, so compare `last_success_at` with `last_error_at`.

*How is it enabled again after the API disabled it?* Use the Console or the API, because Terraform does not change `state`. The command `terraform apply -replace` is another route to an enabled destination, with a risk: the old destination is deleted first, and export stops if the API refuses the new one.